A family office investor wants to know what a buyout would earn over the holding period, but the returns cell in his spreadsheet gives a result he doesn't trust. He entered the purchase and the sale proceeds as positive amounts.

Anthropic's lbo-model skill, in the model-builder plugin of the financial-services repository, lists four points for returns calculations in LBO (Leveraged Buyout) models. Cash flows must carry correct signs, with the investment negative and the proceeds positive, so his purchase amount needs a negative sign. The XIRR function needs corresponding dates for the cash flows. The IRR function, for internal rate of return, needs cash flows in consecutive periods. MOIC follows a simple definition:

```
MOIC = Total Proceeds / Total Investment
```

The skill flags these calculations for special attention because they frequently cause issues across LBO models.